**First-request `usage` for large-context caching**

The `usage` object of a Claude Messages API response splits input across three fields when a system message containing a large document, marked with `cache_control`, is cached for the first time:

| Field | Value on the first request |
|---|---|
| `input_tokens` | Tokens in the user message only |
| `cache_creation_input_tokens` | Tokens in the entire system message, document included |
| `cache_read_input_tokens` | 0 |

The zero appears because no cache hit is possible before the entry has been written.